**Q: The tracker Claude built works fine but feels like a prototype. What should I ask for?**

Ask Claude for motion and small personal touches, which make the difference between a prototype and an app you want to use. Intro animations, hover effects and a setup screen that tailors the experience to you are good requests. Claude Academy's bucket list example asks for a first-time setup that collects the user's name and birthday, puts the name in the header and shows the calculated age somewhere subtle. The same prompt asks that a card marked complete explode into hundreds of tiny, dissolving particles that keep the card's colors. Send requests like these as follow-ups in the conversation where Claude built your tracker.